`device document` is the array inside an Allotrope Simple Model (ASM) device system document that lists an instrument's sub-components. According to the instrument-data-to-allotrope skill in Anthropic's bio-research plugin, each entry carries four fields. `device type` is a standardized type, for example "liquid handler probe head". `device identifier` is a logical name such as "Pod1" and is not the serial number. `equipment serial number` gives the component's serial, and `product manufacturer` gives the component's vendor.